**Why would a client library care about a 10-minute mark?**

*I assumed `max_tokens` was purely the server's business. My Claude SDK call got refused after I made it much larger. Do I have to shrink it again?*

Keep the value and change how you send the request. A Claude SDK can refuse a non-streaming request that could run longer than 10 minutes, and a large `max_tokens` can put a call in that category. The threshold is set per SDK.

Send the request as a stream, then collect the final message with the SDK's helper. You end up with a complete message even if you never show partial output. While Claude thinks, watch your own client or proxy timeout too: reset it on every stream event, or raise it.